At a bike-share operator, the station-alerts agent reports empty docks to Slack. Its developer has a fresh refresh token in hand and is unsure which of several similarly named Java builders should receive it.

For an MCP OAuth credential stored in a Claude Managed Agents vault, the Anthropic Java SDK (beta client) nests the update three levels deep. Working from the inside out:

1. `BetaManagedAgentsMcpOAuthRefreshUpdateParams` holds the new `refreshToken`.
2. That object goes to `.refresh(...)` on `BetaManagedAgentsMcpOAuthUpdateParams`, next to the new access token and expiry.
3. The result goes to `.auth(...)` on `CredentialUpdateParams`.

```java
var refresh = BetaManagedAgentsMcpOAuthRefreshUpdateParams.builder()
    .refreshToken("xoxe-1-new-...")
    .build();

var auth = BetaManagedAgentsMcpOAuthUpdateParams.builder()
    .accessToken("xoxp-new-...")
    .expiresAt(OffsetDateTime.parse("2026-05-15T00:00:00Z"))
    .refresh(refresh)
    .build();

client.beta().vaults().credentials().update(credential.id(),
    CredentialUpdateParams.builder()
        .vaultId(vault.id())
        .auth(auth)
        .build());
```

All three class names contain `Update`, which separates them from the builders used when the credential was first created.